**From rare violations to nearly none**

A policy violation can be caught at two points in a Claude Code workflow: at the moment a file is edited, and later when the change is proposed for merging. A hook covers the first point. Running the identical check on the pull request covers the second, picking up changes that got onto the branch by some other route. A skill alone makes breaches uncommon, and adding the hook brings them close to impossible.